**If I break my `settings.json` with a typo while using Claude Code in VS Code, will anything tell me? I'd hate to think my permission rules are active when they aren't.**

You get a visible warning. Claude Code 2.1.94, released April 7, 2026, added a warning banner in VS Code that appears when `settings.json` files fail to parse. Its purpose matches your concern: it lets you know that your permission rules are not being applied. When the banner shows up, treat those rules as inactive and fix the file so that it parses. This addition was listed for VS Code.